Tool configuration in the beta MCP connector for Claude's Messages API offers several levels of control over a Model Context Protocol (MCP) server. A request can switch on every tool the server has, allowlist only specific tools, or denylist the unwanted ones. Individual tools can also be given custom settings of their own. These choices are made in the MCP toolset inside the `tools` array.